**`toolChoice.mode: "none"` in MCP sampling (SEP-1577)**

`"none"` is one of three values of `toolChoice.mode` on the Model Context Protocol (MCP) `sampling/createMessage` request, alongside `"auto"` and `"required"`. SEP-1577, created 2025-09-30, preferred that it follow OpenAI's behaviour, in which supplying tools together with `"none"` forbids any tool call. The proposal described the Anthropic API as different: there the listed tool might still be called. SEP-1577 is a Final historical record, and the current specification governs. `$Foo` below stands for a tool definition.

```
OpenAI (preferred): tools: [$Foo], tool_choice: "none"          -> forbids any tool call
Anthropic:          tools: [$Foo], tool_choice: {mode: "none"}  -> may still call tool Foo
```